Context limits, opportunities to run work in parallel, and a need for specialization are the examples Anthropic gives of problems that can justify using several LLM agents with separate contexts in place of one. A team should confirm that it faces a genuine constraint of this kind, and that multiple agents would solve it, before accepting the added complexity. This test comes first in the three-item checklist that closes Anthropic's January 23, 2026 article "Building multi-agent systems: When and how to use them."